`quickdesign init`, the setup command of the QuickDesign CLI (@quickdesign/cli), normally runs an ffmpeg check called the doctor, installs the Claude Code skill and logs in. Six flags adjust that: `--skill-only`, `--no-skill`, `--no-auth`, `--no-doctor`, `--force` and `--skill-dir`. The README shows each one with its purpose:

```bash
quickdesign init --skill-only          # just install the skill
quickdesign init --no-skill            # skip skill, just doctor + login
quickdesign init --no-auth             # CI / scripted setups
quickdesign init --no-doctor           # skip ffmpeg check
quickdesign init --force               # overwrite existing skill files
quickdesign init --skill-dir ~/my/skills/quickdesign   # custom target
```